A robotics club's codebase has separate directories for drive control, vision and utilities. Members type "Review my helper file" into the club's assistant, and nothing in that sentence says which directory holds the file.

The assistant uses the Python SDK to give `claude-opus-5-6` Claude Platform's text editor tool (type `text_editor_20250728` for Claude 4 and later models), through which Claude views and edits files by path. Prompts should state file paths clearly, especially with multiple files or files in different directories. The developer can add a path field to the form and put its value in the request:

```python
client = anthropic.Anthropic()

response = client.messages.create(
    model="claude-opus-5-6",
    max_tokens=1024,
    tools=[{"type": "text_editor_20250728", "name": "str_replace_based_edit_tool"}],
    messages=[
        {
            "role": "user",
            "content": "Can you check my utils/helpers.py file for any performance issues?",
        }
    ],
)
```

This wording supplies the directory, the filename and the kind of problem to look for.